How long can a production service keep depending on Claude Haiku 4.5? Anthropic's commitment is that the model will be retired not sooner than October 15, 2026. That date is a lower bound and does not state the day of retirement itself. The model's status is Active (legacy), so it can still be called. A team that runs several Claude models and wants the same two details, lifecycle status and retirement commitment, for each of them should consult the Model deprecations page of the Claude Platform documentation.